**The `prompt` field: rule or condition**

The `prompt` field of a Claude Code prompt hook (`type: "prompt"`) or agent hook (`type: "agent"`, which is experimental) can be phrased in two ways. One is a rule about what to block or allow, such as "Block any Bash command that reads `.env` files". The other is a condition that must hold, such as "All unit tests pass". Both styles are valid for both hook types.

```json
{
  "type": "prompt",
  "prompt": "Block any Bash command that reads .env files"
}
```